**`allowManagedHooksOnly`**

`allowManagedHooksOnly` is a Claude Code managed setting that restricts which hooks, the scripts that run before Claude acts, are permitted to run:

```json
"allowManagedHooksOnly": true
```

Three kinds still run: managed hooks, Agent SDK hooks, and hooks from plugins that managed settings force-enable. Hooks in user, project and local settings are blocked, and that includes `.claude/settings.json`. For this reason Anthropic's AI-native SDLC playbook (August 21, 2026) says an approval gate has to be defined in the managed file's own `hooks` block in order to stay enforced.